Novelist Oona has been talking through the twist ending of her unpublished manuscript with Claude. A writing-group friend wants to see the exchange, and Oona is deciding whether to send a link. She reasons that an obscure address is as good as hidden.

The feature in question is the public link, which on Free, Pro, Max, and Ultra plans gives anyone who holds it a view-only snapshot of a Claude chat. The rule for using it is to treat a public link as public. Content that a person wouldn't post on the open web shouldn't go behind one, since recipients can forward the link and viewers can copy, screenshot, or repost the contents.

Oona's test is direct: would she publish the ending on an open web page today? If the answer is no, this chat shouldn't get a public link.